**Purging stale memories while sessions are live**

Question: I want to run a cleanup that removes outdated entries from a memory store. Some Claude Managed Agents sessions in self-hosted sandboxes have it attached `read_write`. Are those removals final?

Answer: Not necessarily. Each running session has a local copy of the store's files, kept in sync by your worker. If a session's copy of a memory changed since the previous sync and you delete that memory from the store, the worker treats it as a conflict. At the next sync it creates the memory again from the sandbox file, which undoes your deletion. A session that attached the store with `access: "read_only"` can't cause this, since the worker never uploads from such a store. This is beta functionality.